`restriction` and `ban` name two levels of severity for an enforcement action on a Claude Platform user profile. Under a restriction, Anthropic limits how it serves the end customer until the restriction ends, and some of that customer's requests might still succeed. Under a ban, Anthropic has stopped serving the end customer where the ban applies and has no plan to serve them there again. A ban comes without an end date, and the end customer can't clear it.